No public address exists yet for the in-cluster server behind a ferry company's timetable agent, and a developer wants to try it from a laptop.

A port-forward reaches a newly installed self-hosted Claude Managed Agents server on Kubernetes. Run this in one terminal:

```bash
kubectl -n cma-server port-forward --address 127.0.0.1 svc/cma-server 8400:8400
```

In a second terminal, point the `ant` CLI at it, using `127.0.0.1` and not `localhost`:

```bash
export ANTHROPIC_BASE_URL=http://127.0.0.1:8400
```

Because of `--address 127.0.0.1`, the forward fails when another program already holds the port. Stop there, free the port, and rerun the command before sending anything, since that program could read the keys you send to it. These names belong to a new install; a server values file with `earlierNames: true` uses different ones.